# How to Set Up the Anthropic Terraform Provider with Two Credentials

These steps configure the Anthropic Terraform provider for one organization and add a second identity for selected resources.

**Step 1: Check the Terraform version.** Any release from 1.0 onward runs the provider. Release 1.11 or later is needed if the configuration will set write-only secrets.

**Step 2: Declare the provider.**

```terraform
terraform {
  required_providers {
    anthropic = {
      source = "anthropics/anthropic"
    }
  }
}
```

**Step 3: Name the organization.** Run `ant auth status` with the `ant` CLI to see the organization's ID, and put it in `organization_id`. The `workspace_id` argument is optional, and setting it also pins the workspace that the resources live in.

```terraform
provider "anthropic" {
  organization_id = "00000000-0000-0000-0000-000000000000"

  # workspace_id = "wrkspc_00000000000000000000000"
}
```

**Step 4: Add the second credential.** Log in with `ant auth login --profile research`, then write another provider block that has an `alias` and a `profile`.

```terraform
provider "anthropic" {
  alias           = "research"
  organization_id = "00000000-0000-0000-0000-000000000000"
  profile         = "research"
}
```

**Step 5: Point resources at it.** Set `provider = anthropic.research` on each resource that should use the research credential.

**Step 6: Pass secrets carefully.** The provider's write-only arguments have names that end in `_wo`, and vault credential secrets are one example. Their values never enter Terraform state. A saved plan is a separate matter: it still holds any secret that was typed into the configuration or supplied through an ordinary variable. Supply secrets through variables declared with `ephemeral = true`.